**Q: Reading the Zoom plugin's Linux command channel example, I take it that `return G_SOURCE_REMOVE` is what stops the idle callback from firing repeatedly. Have I understood it?**

Yes. In that example, from the partner-built Zoom plugin in Anthropic's knowledge-work-plugins repository, `sendCommandOnMainThread` is the function passed to `g_idle_add()`. It runs on the GLib main thread, where Zoom Video SDK calls are safe. It gets the command channel, broadcasts the queued string, deletes the heap-allocated context, and returns `G_SOURCE_REMOVE` so that it runs only once.

```cpp
static gboolean sendCommandOnMainThread(gpointer data) {
    auto* ctx = static_cast<SendCmdContext*>(data);
    IZoomVideoSDKCmdChannel* ch = ctx->sdk->getCmdChannel();
    if (ch) {
        ZoomVideoSDKErrors err = ch->sendCommand(nullptr, ctx->cmd.c_str());
        if (err != ZoomVideoSDKErrors_Success) {
            printf("[CMD] Send failed: %d\n", err);
        }
    }
    delete ctx;
    return G_SOURCE_REMOVE;  // One-shot — do not repeat
}
```

The context is deleted whether or not the channel was available.